**The summary and the answer land together**

*I switched on a readable thinking summary so chat users would have something to look at. It pops up right before the reply instead of during the pause. Misconfigured?*

Possibly not. A readable summary, chosen through the `display` field of the thinking configuration on the Claude API, is the option suited to a chat UI. On some models, though, the summary arrives only when thinking ends, and then it fills none of the wait. Your symptom matches that behavior, so check how the model you use delivers it. Measure the time until the user first sees anything to learn whether the summary helps. Keep time to first text and time to finish beside it, since a display setting can make the answer arrive later.